**`query()` with a plugin skill in the Python Agent SDK**

`query` from the `claude_agent_sdk` package runs a plugin skill when `prompt` holds the namespaced skill name and `ClaudeAgentOptions` lists the plugin's local directory. It is iterated with `async for`. Replies arrive as `AssistantMessage` objects, whose `content` holds blocks; each `TextBlock` exposes its text as `block.text`.

```python
import asyncio
from claude_agent_sdk import query, ClaudeAgentOptions, AssistantMessage, TextBlock


async def main():
    async for message in query(
        prompt="/my-plugin:greet",
        options=ClaudeAgentOptions(
            plugins=[{"type": "local", "path": "./my-plugin"}]
        ),
    ):
        if isinstance(message, AssistantMessage):
            for block in message.content:
                if isinstance(block, TextBlock):
                    print(f"Claude: {block.text}")


asyncio.run(main())
```